A beta header is Claude Platform's means of opening up functionality that has not yet joined the standard API. Two kinds of functionality are reached this way: experimental features and new model capabilities. Claude Managed Agents supplies a concrete case. Its agent configurations, which are reusable and versioned definitions of an agent's persona and capabilities, are in beta on every model and require the header `managed-agents-2026-04-01`.